Anthropic's activity in Amazon S3 and AWS KMS for an Enterprise Frontier Safeguards (EFS, in beta) customer-owned bucket is carried out by principals in your own AWS account, namely the roles that the setup creates. Anthropic's callers reach those roles, and only those roles, in the account where the bucket lives. The setup files grant the callers just two calls for this purpose, `sts:AssumeRole` and `sts:SetSourceIdentity`.